**Q: Asking the claude-for-legal investigation skill "what do we still need" covers more than unchecked checklist items, I think. True? And can it check Upjohn warnings?**

True on both counts. For a coverage query, the internal-investigation skill in Anthropic's employment-legal plugin has Claude read `sources-checklist.yaml` and the `evidentiary_gaps` in `log.yaml`. It then reports three things: checklist items still open, evidentiary gaps already logged, and any accounts that reference sources not yet gathered. An Upjohn query ("have we documented Upjohn warnings") concerns the warnings that the skill's HR checklist expects to precede interviews and be documented. For that, Claude is told to check the Upjohn checklist item and any log entries tagged as Upjohn documentation, and to flag the matter if this is not yet completed.